**Q: Does Orion by Gravity look beyond a company's own numbers? I heard it brings in outside data too.**

You heard correctly, going by its listing in the Claude marketplace. The page for the Orion by Gravity plugin states: "Orion connects your business metrics with external data sources." It introduces that statement with the premise behind it, which is that "Your data is only telling half the story."

The listing's argument, then, is that a company's internal data gives an incomplete picture, and that Orion, which it calls an autonomous AI analyst, links those business metrics with data from outside the company. Both the premise and the capability are claims that the marketplace listing makes for the product.